# Worked example: three turns with an MCP server

This example follows a conversation on the Claude beta Messages API that uses an MCP server declared in `mcp_servers` as `tickets`.

**Turn 1.** The response includes a block recording the tools that the server returned while the response was produced:

```json
{
  "type": "mcp_tool_listing",
  "mcp_server_name": "tickets",
  "tools": [
    {
      "name": "get_ticket",
      "description": "Fetch one ticket",
      "input_schema": {"type": "object", "properties": {"id": {"type": "string"}}}
    }
  ]
}
```

The entry is a `BetaMCPToolParam`, the same shape that fills the pinned `tools` array of an `mcp_toolset`. Its `name` is plain `get_ticket`, with no server prefix. The `input_schema` is the server's own, word for word, and `description` is optional.

**Turn 2.** The application returns the assistant message unchanged, listing included. The API reuses that listing for the `tickets` toolset, so the MCP server is not asked again. This time the response contains a `fallback` block, which separates content produced before a fallback hop from content produced after it.

**Turn 3.** The application echoes the `fallback` block in `messages[].content` at its original position. The block is not rendered into the prompt, and it is validated against neither the top-level `model` nor the `fallbacks` chain. Care is still needed: some blocks before the turn's final `fallback` block have to be dropped, and a dropped `tool_use` gets no `tool_result`.

Ticket work is now finished, so the application adds a block with `type: "tool_removal"` whose `tool` references the toolset by name. The reference may point to a tool or MCP toolset from the request's `tools`, or to one defined earlier in `messages`. From here on, the model is no longer offered it.